`kubectl delete job,sa,role,rolebinding,netpol` with a field selector removes a failed setup Job and its objects from a Helm install of a Claude Enterprise MCP tunnel. Run it when the Job or its pods remain after you delete a compromised tunnel's credentials:

```bash
kubectl delete job,sa,role,rolebinding,netpol -n mcp-tunnel \
  --field-selector metadata.name=mcp-tunnel-setup
```

With Argo CD, an object can stay afterward. Remove its `argocd.argoproj.io/hook-finalizer` finalizer, for example with `kubectl edit`.